**Claude's custom Home Screen widgets are iPhone-only, right?**

No. You can ask Claude to build custom widgets for the Home Screen of an iPhone, an iPad, or an Android device. Anthropic announced the feature under the title "Make your own phone widgets with Claude."

Two conditions apply. Widgets are available in beta on the Pro, Max, and Ultra plans, so check which plan you are on. You also need to update the Claude app to get started. An Android user on a Max plan, for example, would update the Claude app and then ask Claude to build the widget they want for their Home Screen.